**`c` on a server that requires OAuth (MCP Inspector TUI)**

`c` is the Connect key of the MCP Inspector TUI, the Inspector's terminal interface, and it also begins authorization for HTTP and SSE servers:

1. Select the HTTP or SSE server and press `c`.
2. When the server requires authorization, the TUI starts OAuth automatically and opens the authorization URL in a browser.
3. The browser redirect lands on the TUI's loopback listener, the local address that receives the OAuth callback, and the connection completes by itself.

There is no need to press `c` a second time.